**Finding an accelerated build for each binder-design step**

Someone wanting RFD4-Proteina must install it from `https://github.com/RosettaCommons/RFD4-Proteina` and read its model card at `https://huggingface.co/nvidia/RFD4-Proteina`, because no accelerated kit exists for it. Kits do cover AF2 initial guess for interface scoring and ProteinMPNN with soluble weights. Prediction kits are OpenFold3, Protenix, Chai-1, Boltz-2, ColabFold and ESMFold2 with its fast, alignment-conditioned and no-alignment variants. Generator kits are mosaic, Genie 3, Proteina-Complexa, BoltzGen, PXDesign, `colabdesign` for BindCraft, RFdiffusion, RFdiffusion3 and ESM cookbook gradient-guided design through ESMFold2. The Binder Gauntlet guide picks these from Anthropic's `uplifting-biomolecular-modeling` release.